# Surfaces and Access in Claude Enterprise

A *surface* in Claude Enterprise is a place where members of an organization use Claude. Claude chat, Claude Cowork, Claude Code and Claude for Microsoft 365 are examples, and one contract can include several of them. Under most Claude Enterprise contracts, the organization can switch on any surface that its contract covers.

Having a surface in the contract does not settle who uses it. That question belongs to Access, the second of the five decisions in a Claude Enterprise deployment, which is taken once the organization's groups have been created. Access means deciding which groups receive which surfaces and at what point. The aim is for each surface to reach a group when the rollout strategy calls for it, instead of turning everything on for everyone on the same day.

Two layers control the outcome, and a group can use a surface only when both permit it. The first is the organization-wide toggle, an on/off switch that each surface has for the whole organization. It acts as a ceiling: while it is off, no member has the surface, whatever their role allows. The second is the role grant, which determines who has access beneath that ceiling.

How the second layer plays out depends on the kind of role a member holds. Members on the built-in roles receive every surface that is switched on for the organization. A member on a Custom role receives a surface only after it has been granted to that role. Switching on Claude Cowork for the organization, for example, gives it to all built-in-role members, while Custom-role members go without it until their role carries the grant.